**How to handle errors from Claude in a Foundation Models app (Swift)**

Claude for Foundation Models (`ClaudeForFoundationModels`) is a Swift package that lets an app use Claude as a server-side language model through Apple's Foundation Models framework. The package is in beta. It targets the iOS 27, macOS 27, visionOS 27 and watchOS 27 betas with Xcode 27 (beta), and its APIs may change before general availability.

1. Create a `ClaudeLanguageModel` and hand it to a `LanguageModelSession`, the same session type that drives Apple's on-device model.
2. Put the call to `respond(to:)` inside a `do` block.
3. Add a `catch` clause for each `ClaudeError` case that the app reacts to. `ClaudeError` is the package's type for provider errors that have no matching Foundation Models `LanguageModelError`, and matching on its cases is how an app sends the user into the right product flow.
4. End with a general `catch` for everything else.

```swift
import FoundationModels
import ClaudeForFoundationModels

let model = ClaudeLanguageModel(
  name: .sonnet5,
  auth: .apiKey(ProcessInfo.processInfo.environment["ANTHROPIC_API_KEY"] ?? "")
)
let session = LanguageModelSession(model: model)
let prompt = "Plan a 4-day trip to Buenos Aires."

do {
  let response = try await session.respond(to: prompt)
  print(response.content)
} catch ClaudeError.missingCredential {
  // Prompt for an API key.
} catch {
  // Foundation Models errors (guardrails, context length, decoding) and transport errors.
}
```

Here the one specific clause matches `ClaudeError.missingCredential`, and the app answers it by asking for an API key. The `.apiKey` mode in this code is meant for simulator iteration. A key bundled into a shipping app can be extracted, so a release should not include one. The recommended mode is `.appAttest(clientID:)`, which needs a physical device.